AngelList MCP, which powers the AngelList plugin in the Claude marketplace, is backed by financials that "refresh daily instead of once a quarter," according to AngelList's listing. MCP stands for Model Context Protocol. AngelList states in the same listing that fund managers using the product make investment decisions on current numbers.